The `data` object in a Claude Managed Agents session webhook, such as `session.status_idled`, holds five fields: `type`, `id`, `session_id`, `organization_id` and `workspace_id`. `type` names the event kind, and `session_id` identifies the session concerned. `id` is deprecated. The object is nested inside the webhook's JSON envelope and is thin: it carries the event type and IDs only, not the session's state.

```json
"data": {
  "type": "session.status_idled",
  "id": "session_01XYZ...",
  "session_id": "session_01XYZ...",
  "organization_id": "8a3d2f1e-...",
  "workspace_id": "c7b0e4d9-..."
}
```